A junior engineer has inherited a half-finished Unity app that is supposed to host Zoom video sessions. He has found a folder of guidance files and doesn't know which to open first.

The `zoom-video-sdk-unity` skill in the partner-built Zoom plugin (anthropics/knowledge-work-plugins repository) sets the order in a numbered "Start Here" list:

1. `unity.md`
2. `concepts/lifecycle-workflow.md`
3. `concepts/architecture.md`
4. `examples/session-join-pattern.md`
5. `scenarios/high-level-scenarios.md`
6. `references/unity-reference-map.md`
7. `references/environment-variables.md`
8. `references/versioning-and-compatibility.md`
9. `troubleshooting/common-issues.md`

He begins with `unity.md` and the two concept files, then reads the session-join example and the high-level scenarios. The three reference files come next, covering the Unity reference map, environment variables, and versioning and compatibility. Troubleshooting of common issues is the ninth and final entry.